"Classification with Claude" is a guide in Anthropic's claude-cookbooks GitHub repository, kept in the `capabilities/classification/` folder. It teaches how to use Claude for classification tasks, and it gives particular attention to scenarios with complex business rules and limited training data. The guide belongs to the repository's Capabilities directory, a collection of guides that each explore one capability of Claude in depth.